**Our ops lead asks three things before we deploy long-running agents on the Claude Platform: where credentials go, whether we can audit behavior, and what happens as the model improves. What does Anthropic say?**

On security, Anthropic says credentials stay out of the sandbox, encryption is built in, and state persists automatically.

For auditing, session tracing records what every agent did and why, and built-in analytics are there to help improve agent performance.

The third answer concerns the underlying harness, which Anthropic says is optimized for Claude. Its stated consequence is, "As the model improves, your agents improve with it." All three points belong to Anthropic's offering for building and deploying long-running agents at scale.